**Q: Someone mentioned an experimental Code Mode in Claude Desktop. When can our users get it on installs we manage, and how do I make sure it stays off?**

Claude Desktop v19.9903.0 (2026-12-10) added Code Mode, labeled experimental, to third-party (3P) installs that an organization manages. It's available only when all of these hold:

- The person turns it on in `settings.json`.
- Your `coworkEgressAllowedHosts` setting is `*`.
- You don't limit folders or built-in tools.

To keep Code Mode off, add `REPL` to `disabledBuiltinTools`, the setting that lists built-in tools to turn off. If your configuration already has a narrower `coworkEgressAllowedHosts` value than `*`, or limits folders, it doesn't meet the conditions for Code Mode.